In a PHP app that writes car-rental damage reports, several rental agencies are flagged "do not renew". One agency's suspension is over, and a teammate proposes resetting every flag at once.

The app uses Linked billing (Claude Platform OAuth, in beta), in which a connection ties an agency's Claude organization to a user profile. The refresh pattern puts a connection on hold when its refresh token might have been used, because sending that token again can end the customer's link. After a suspension ends, the hold is lifted only where the recorded reason is `invalid_grant`. A hold marked `lost`, or anything else, remains.

The PHP fields are `onHold` and `holdReason`, and TypeScript and Java spell them the same way. Python uses `on_hold` and `hold_reason`, while C# and Go use `OnHold` and `HoldReason`.